`CU_ENABLE_COMPUTER_USE_TOOLS` is an environment variable read by the computer-use-best-practices quickstart in Anthropic's claude-quickstarts repository. Setting it to `false` disables the `computer` tool entirely, which gives a browser-only run in which the macOS agent does not touch the desktop. It is placed in front of the usual run command:

```bash
CU_ENABLE_COMPUTER_USE_TOOLS=false python -m computer_use \
  "Navigate to https://en.wikipedia.org/wiki/Special:Random three times, \
   take a screenshot each time, then summarize what you saw."
```